**Pairing session: the one-liner that worked until thinking was enabled**

Two developers were looking at a PHP helper built on the Anthropic PHP SDK. It ended with this line:

```php
echo $message->content[0]->text;
```

**Noor:** It ran fine yesterday. Today I enabled extended thinking, the mode where Claude reasons before it answers, and now this line throws.

**Tomas:** What do you think sits at index zero?

**Noor:** The answer.

**Tomas:** Only sometimes. In a Claude API response, `$message->content` is an array of blocks, and they don't share one class. It can hold a `TextBlock`, a `ToolUseBlock` and a `ThinkingBlock` side by side. With extended thinking enabled, a `ThinkingBlock` can come first, and reading `->text` on a first block that isn't a `TextBlock` throws.

**Noor:** So I switch to index one?

**Tomas:** That is the same guess at a different position. Ask every block what it is before you read it:

```php
foreach ($message->content as $block) {
    if ($block->type === 'text') {
        echo $block->text;
    }
}
```

**Noor:** That prints all the text blocks. My helper should show just the first one.

**Tomas:** Then leave the loop at the first match:

```php
foreach ($message->content as $block) {
    if ($block->type === 'text') {
        echo $block->text;
        break;
    }
}
```

**Noor:** And if I turn thinking off again in some other call?

**Tomas:** Keep the check anyway. A `ThinkingBlock` is one example of a first block that isn't text, and the unguarded line fails for any such block. The test `$block->type === 'text'` goes in front of `->text` every time.